`_meta` is the request metadata of the Model Context Protocol (MCP). In the 2026-07-28 specification, every request MUST include the required `_meta` fields, and that rule covers `resources/list` and `resources/read` like any other request. The metadata consists of these keys:

- `io.modelcontextprotocol/protocolVersion`
- `io.modelcontextprotocol/clientInfo`
- `io.modelcontextprotocol/clientCapabilities`

The specification's example resource requests leave `_meta` out, but they do so only for brevity. A real request still has to carry the required fields.